An architecture studio's project app stores the IDs of about forty drawings per project, all uploaded to the Claude API. To show their names and sizes, the developer pulls the entire file list page by page and discards everything that doesn't match.

The `ids[]` query parameter of the Claude API's List Files endpoint (`GET /v1/files`) replaces that workaround. It is an optional array of strings that restricts the result set to files whose `id` is in the list. It accepts at most 100 entries, counted after de-duplication, so forty IDs fit in one request.

Two rules shape its use. First, `ids[]` is mutually exclusive with both `page` and `limit`, so the developer has to drop those parameters. Second, the response is always a single page with `next_page` set to null. Any ID that does not resolve to a visible file, a deleted file included, is silently left out.